**Confirming a key-based Claude Platform on AWS connection in Claude Desktop**

A count of discovered models is what Claude Desktop on 3P displays when **Test connection** passes for Claude Platform on AWS with a key. To get there, choose **Claude Platform on AWS** as the **Inference provider**, pick **Static API key** or **Helper script** (a script that prints the key) as the **Credential kind**, and complete the connection fields. After the test, finish with **Apply Changes** and **Save & Restart**. These provider settings are in the **Connection** section of the window opened by **Developer > Configure Third-Party Inference…**.